**Timeline: what the Token Weather band shows across a Claude Code session**

Token Weather is a mod for Claude Code that prints one line above the prompt with a weather icon, the percentage of context used, token counts and a small chart of recent turns. The sequence below follows its hooks, using figures from the mod's own test, which ran on Claude Haiku 4.5 with a 200k window and a test repo of five 42 KB source files.

1. **Session start.** The `session.start` hook takes a first reading so that the band appears before any turn. It shows 0% at this point, since no response has yet reported usage.
2. **While a turn runs.** The line does not change. Token Weather refreshes once per turn, never in the middle of one.
3. **First turn ends.** The `turn.complete` hook calls `$.session.usage()` and reads `context`. In the test, the band moved to ☀ Clear at 18%. Subagent turns are skipped; only main-loop turns produce a reading.
4. **Second turn ends.** After four large files had been read, the band showed ☂ Showers at 67%:

```text
 ☂  Showers  67% of context  134.4k / 200k   last turns ▁▂█  ▲ +98.3k last turn
```

5. **Third turn ends.** One more file brought the band to ☇ Storm at 81%.

In the line above, the last bar is drawn full height even though the window is only 67% used. Token Weather scales each bar against the fullest turn in view, which keeps growth visible when fill is low. For the absolute amount of context consumed, the percentage is the number to read.